A developer evaluating add-ons for her own use wants to know exactly what actions a shopping helper gives Claude before she installs it. The marketplace listing for the Shopping by Supraise plugin names 12 tools:

```
create_cart
create_checkout
create_surprise_plan
get_account
get_cart
get_checkout
get_product
lookup_catalog
search_catalog
search_orders
update_cart
update_checkout
```

The list lines up with what the plugin offers: product search across major US retailers, carts, checkouts, order tracking and gift plans. She should note two limits. Searching works without an account, while carts, checkouts, orders and gift plans need a Supraise account. Even with the checkout tools, nothing is bought inside Claude, because she reviews and pays on supraise.com.